**A study app that quizzes students on one PDF chapter**

Many questions will target the same chapter, so the app benefits from caching it. The Python request to Claude marks the document and then asks its question:

```python
client = anthropic.Anthropic()
message = client.messages.create(
    model="claude-opus-5-6",
    max_tokens=1024,
    messages=[{"role": "user", "content": [
        {
            "type": "document",
            "source": {"type": "base64", "media_type": "application/pdf", "data": pdf_data},
            "cache_control": {"type": "ephemeral"},
        },
        {"type": "text", "text": "Write three quiz questions on this chapter."},
    ]}],
)
```

`pdf_data` holds the chapter in base64. Notice that the marker goes beside `source`, outside its braces. That `cache_control` field turns on prompt caching, which improves performance on repeated queries.